**Got `api_key_sensitive_actions_disabled` back while removing a workspace member. Is my key broken?**

Your key isn't the wrong key so much as the wrong kind of credential. In a Claude Console organization, removing a workspace member through the Admin API is a sensitive action, meaning a request that can change who has access, weaken protections or move data. When one of these is sent with an API key and rejected, the response is a 403, and `error.details.error_code` holds `api_key_sensitive_actions_disabled`.

Resend the same request with an access token that has the `org:admin` scope. Also unset `ANTHROPIC_API_KEY` first, because the SDK and the `ant` CLI send the key when both credentials are set.